**Q: Say I ask for a depo outline and mention I want to post it to a company-wide list. Am I right that the litigation-legal plugin's deposition-prep skill won't just stamp it privileged and help me paste it?**

You're right. The deposition-prep skill in Anthropic's litigation-legal plugin counts a company-wide list among the destinations that waive privilege protection. When a destination looks outside the privilege circle, the skill tells Claude to flag the problem and offer three choices: (a) the privileged version for legal only, (b) a sanitized version for the broader channel, or (c) both. What Claude is told not to do is silently apply a privileged header and then help paste the output somewhere that header won't protect it.